A Workload Identity Pool with a GitHub provider handles Google Cloud sign-in for the Claude Security Plugin's GitHub Action. The provider's issuer is `https://token.actions.githubusercontent.com`, its attribute mapping is the first line below, and its attribute condition tests `assertion.repository_id` against the repository's numeric ID, `<repo-id>`. On a service account created for the purpose, grant `roles/iam.workloadIdentityUser` to the principal set on the second line.

```text
google.subject=assertion.sub,attribute.repository_id=assertion.repository_id
principalSet://iam.googleapis.com/projects/PROJECT_NUMBER/locations/global/workloadIdentityPools/POOL/attribute.repository_id/<repo-id>
```